**Turning a test failure into an Agent Skill revision**

"When Claude used this Skill, it forgot to filter by date for Q4. Should we add a section about date filtering patterns?" Specific feedback of this kind is what a developer brings back to the Claude instance that wrote an Agent Skill. It comes from trying the new Skill on similar tasks and checking information lookup, rule application and overall success. The tester is a fresh instance with the Skill loaded, known as Claude B, and the author is Claude A.